Testing a pet-supply MCP server from his terminal, Gabriel asks Claude Code for his orders and gets a message about signing in instead of data. He assumes that he has broken something.

```bash
claude -p "Show my orders from the authtest server." --allowedTools mcp__authtest__get_my_orders
```

The server, added to Claude Code as `authtest`, uses lazy authentication: public tools work without sign-in, and protected tools such as `get_my_orders` are refused until the user authenticates. Since Gabriel hasn't signed in to the server, the tool result that Claude receives is `MCP server "authtest" needs you to sign in again (run /mcp to re-authenticate)` rather than order data. This is the expected outcome for the protected path.

The `claude -p` command only sends one prompt and prints the answer. To sign in from Claude Code, Gabriel opens an interactive session and runs `/mcp` there.